Lena built a mod for Claude Code that draws up a timeline of what happened in each turn. Her timeline had gaps: some tool calls were carried out by the API itself, and her hook's result gave her no record of them.

The missing data arrived in Claude Code 2.1.290, released on October 5, 2026. That version added `serverToolUses` to the result of a mod's `turn.step` hook. The field lists the tool calls that the API ran itself, namely the advisor. Every entry carries five things: the call's id, name, input, start and end.

To close the gaps, Lena updates to 2.1.290 or later and reads `serverToolUses` from the `turn.step` result. The name and input tell her what was called, the id identifies the call, and the start and end let her place it on the timeline.